Claude Code's automated security reviews come in two forms. The first is the `/security-review` command, which runs an on-demand check inside a Claude Code session whenever the developer asks for one. The second uses GitHub Actions, where an installed and configured action reviews pull requests automatically. In both forms the review looks for common security vulnerabilities, and it should complement manual code review instead of replacing it.